According to the `dpa-review` skill in the privacy-legal plugin of Anthropic's claude-for-legal repository, a vendor's promise of "industry standard security" in a Data Processing Agreement "Means nothing". In a review where the user's company is the controller, Claude is told to require something concrete in its place. The skill gives two options: an annex listing specific controls, or a reference to a named standard, with SOC 2 and ISO 27001 as its examples.